Sofia handles offboarding for an engineering department. A contractor's account was disabled in the company directory this morning, and she wants to know when his Claude Code access ends. She also doesn't want current staff logging in over and over.

Refresh tokens in Claude apps gateway address both points. A refresh token lets the gateway renew a developer's session silently. When the identity provider (IdP) disables a user and refuses the next refresh, that user's session ends within `ttl_hours`, the session lifetime set as `session.ttl_hours` in `gateway.yaml`. The contractor's session may therefore outlast the disabling by up to that period.

To obtain a refresh token, the gateway requests the `offline_access` scope by default. If the IdP requires explicit consent for offline access, Sofia's identity team configures the OAuth client to allow it. Google ignores `offline_access` and needs `oidc.scopes` and `oidc.extra_auth_params` set instead.